**Show it on screen, but don't treat it as a quote**

To let users follow a Claude Opus 5.6 agent, keep the order of the Messages API response, output every `text` block, and output the `thinking` blocks too, skipping those that are empty. You can also prompt the model to give progress updates (longer text between tool calls). Avoid using the content of those `thinking` blocks for anything beyond presentation. It consists of summaries, requested through `display` in the `thinking` object, and the wording isn't the model's original.